A logistics company's on-call engineer gets one generic "batch failed" alert whenever the invoice-reconciliation agent has trouble, and wants alerts that say what went wrong. The agent uses dynamic workflows in Claude Managed Agents (beta), starting a workflow run for work with many pieces.

Three cases can be told apart. If the server refuses a workflow at the start, a `workflow_run.error` event arrives and no run exists. After the start, the server enforces other limits besides those on threads, lifetime and open runs, and going over one ends the run with `result.error.type: "unknown_error"`. A workflow found to break a rule for workflows that is not a limit ends the run with `result.error.type: "program_error"`. Both endings come after a `workflow_run.error`. The alerting code should listen for that event and, when a run exists, read `result.error.type` once the run ends.